**Should our debugging runbook become Claude's thinking plan?**

*Our senior engineers have an ordered routine for diagnosing bugs. Surely making Claude follow it, step one through eight, beats letting it improvise?*

Often it doesn't. With current Claude models, including Claude 4.6 and later and Claude Haiku 4.5, a short general prompt like "think thoroughly" often produces better reasoning than a step-by-step plan written by hand. The cause is that Claude's reasoning frequently goes beyond what a person would prescribe. "Often" isn't "always," but the general instruction is the one to prefer.

If you want your engineers' approach to carry over, show it through worked examples instead: present each past bug as a problem, the method to apply, and the expected answer.